The Champion kit for Claude Code covers three topics. The first is what to share, the second is how to answer questions, and the third is how to grow adoption of Claude Code on your team. All three are addressed to engineers who advocate Claude Code internally, for whom the kit serves as a playbook.